Reading one Plugin from the command line in a Claude Enterprise organization takes a URL and two headers. The URL ends with the Plugin's ID, one header states the API version, and the other passes an accepted key, such as an Admin API key with the `read:plugins` scope, after the word `Bearer`.

```bash
curl https://api.anthropic.com/v1/organizations/plugins/$PLUGIN_ID \
    -H 'anthropic-version: 2026-10-21' \
    -H "Authorization: Bearer $ANTHROPIC_API_KEY"
```

This curl command calls Get Plugin in the Claude API's Plugins API.